A price-comparison service for camping gear wants an agent that reads shops' pages online and splits large jobs among other agents. The developer tested the design at a previous company and expects the same options on her new employer's server.

On a self-hosted Claude Managed Agents server, what she gets depends on how the server is set up. Three things need checking:

* **Web tools:** They must be turned on before agents can search or fetch. Which web tools exist depends on the server's inference provider.
* **Agent definition:** When she sets an agent's model, system prompt, and versions, some fields depend on the inference provider too.
* **Multiagent orchestration:** This is the feature for handing work to other agents. The server's settings can limit or turn off dynamic workflows.

If someone else runs the server, she asks that person about the inference provider and these settings before she copies a hosted example.